Noah builds a React booking site for a chain of climbing gyms. While working in Claude Code he keeps switching to a browser to read library documentation, and he tests the booking form by clicking through it himself.

Two MCP servers, which are external tool integrations, match these problems according to the `claude-automation-recommender` skill in the claude-code-setup plugin of Anthropic's anthropics/claude-plugins-official repository. When a project uses popular libraries such as React or Express, the skill recommends **context7** for live documentation lookup. When a frontend has UI testing needs, it recommends **Playwright** for browser automation and testing.

Noah's project shows both signals: React is a popular library, and the form needs UI testing. The skill only recommends and changes no files, so Noah adds the servers himself or asks Claude separately for help.